# Code review: moving a Python call to adaptive thinking

**Context.** The pull request replaces a fixed thinking budget with adaptive thinking, in which Claude decides per request whether and how long to think. It uses the Anthropic Python SDK with Claude Opus 5.6 on the Claude API.

```python
client = anthropic.Anthropic()

response = client.messages.create(
    model="claude-opus-5-6",
    max_tokens=16000,
    thinking={"type": "adaptive"},
    messages=[{"role": "user", "content": prompt}],
)

for block in response.content:
    if block.type == "text":
        print(block.text)
```

**Comment 1: no `budget_tokens`.** Removing it is right. Adaptive thinking has no fixed budget and doesn't take that parameter. Any other call in the repository that still sets one needs the extended thinking migration before it can use adaptive thinking.

**Comment 2: the explicit `thinking` value.** Keep it. The Messages API has adaptive thinking on by default, but this setting also turns it on for models where thinking starts off, so the request survives a model swap. If someone later wants thinking off, `{"type": "disabled"}` works only on models that accept it.

**Comment 3: `max_tokens`.** Revisit this number if the effort level is `high` or higher. From that level upward, Claude is more likely to use the whole output limit, so it needs headroom.

**Comment 4: evidence before merge.** Please replay one set of requests on both the old and new code. Report thinking frequency, output tokens, latency, and answer quality for each run.